Launch day arrived for Mei's legal-research connector: it passed review and went live in the Claude directory. Her manager had drafted an announcement calling it "Verified," but the listing says **Community**, and he asks whether something went wrong.

Nothing did. A connector published in the Claude directory is listed with the **Community** label by default. Being published and being Verified are two different things: a listing becomes Verified through connector verification, which is its own topic with its own explanation of how a listing earns that label. Mei can tell her manager that Community is the normal label for a newly published connector and that the announcement shouldn't say Verified while the listing carries the Community label.